A 14-day free trial with $10 CAD of usage, and no card required, is how a new account starts on one app hosting service in the Claude marketplace. Someone without an account can create one while connecting the plugin to Claude. The service offering this trial is Nimbus Land, whose hosting is on servers in Canada.